**Why a skill under "Shared with you" can be disabled but not deleted**

Two kinds of skills sit in the "Shared with you" section for a user in a Claude organization, and they differ in what the recipient may do. One sent by a colleague peer-to-peer can be disabled or deleted. The other kind can only be disabled. That second kind reached the recipient through group membership: any user may send it once an admin has enabled group sharing, with no owner approving it first. It is a skill shared with a group.